# Code review: a FileChanged hook configuration for Claude Code

This change adds `FileChanged` hooks, which Claude Code runs when a watched file changes on disk. The second group is meant to handle paths that another hook supplies dynamically.

```json
{
  "hooks": {
    "FileChanged": [
      {
        "matcher": "^\\.env",
        "hooks": [{ "type": "command", "command": "/path/to/reload-env.sh" }]
      },
      {
        "matcher": "*",
        "hooks": [{ "type": "command", "command": "/path/to/normalize-line-endings.sh" }]
      }
    ]
  }
}
```

```bash
#!/bin/bash
FILE=$(jq -r .file_path)
perl -pi -e 's/\r$//' "$FILE"
```

**Fine as written.** Each group pairs a `matcher` with a `hooks` array of `command` entries, and the script takes the absolute path from `file_path` on stdin. Make the script executable.

**First matcher.** Besides filtering groups by the changed file's basename, this value builds the watch list: it is split on `|`, and each piece becomes a literal filename in the working directory. The regex watches a file actually named `^\.env`. Write `".envrc|.env"` to watch exactly those two files.

**Second matcher.** `"*"` matches every file, but it also registers a literal file named `*`. Omit the matcher. An omitted matcher matches every watched file and adds nothing to the list.

**Seeding.** Dynamic paths come from a hook returning `watchPaths`, and the watcher starts only when something names a file. The corrected first group provides that seed. A `SessionStart` or `CwdChanged` hook that returns `watchPaths` would too.

**Blocking: infinite loop.** `perl -i` rewrites the file even with zero substitutions, and every rewrite reruns the hook. Guard on precisely the condition being fixed:

```bash
if grep -q $'\r$' "$FILE"; then
  perl -pi -e 's/\r$//' "$FILE"
fi
```